The approval hook for a bike-share company's maintenance-ticket agent stops two risky actions for a supervisor and waves the rest through. A teammate asks whether any script could run in a page without the supervisor seeing it.

```python
GATED = {"javascript_exec", "file_upload"}

def confirm(context):
    if context.member not in GATED:
        return True
    return ask_user(f"Allow {context.member}?")  # the app's own prompt
```

It could. This is a `confirm` callable for the beta browser toolset in the Claude Python SDK, and it filters by member name alone. A `javascript:` URL runs script in the current page, yet `confirm` receives that call as an ordinary `navigate` and returns `True`. The TypeScript SDK has the same gap.

Anthropic's example setup closes it earlier: its URL policy, passed as `url_policy` (TypeScript: `urlPolicy`), refuses `javascript:` URLs before `confirm` runs. The company's browser driver must refuse them too.